Buyers using a used-car auction assistant ask it to compare thirty listings, watch an unchanging spinner while it pulls vehicle histories, and reload the page because they assume that it froze.

Progress updates on the Claude Messages API address this. They are short notes that Claude writes between tool calls on what it found and what comes next. Shown as a status line for each step, they keep a long task from looking stalled, and no reasoning appears on screen. They are also the fix when a team switched models and the notes between tool calls stopped showing as text.

On a supported model such as `claude-sonnet-5-6`, set `thinking.display` to `"updates"`, send the `thinking-display-updates-2026-08-18` beta with each request (the setting is in beta), and display every thinking block that has text. Claude can skip an update or put a remark in a text block, so render text blocks as well.